**Q: I run our Claude apps gateway with `auto_include_builtin_models`, so Opus 5.6 should appear by itself, right? Users say it's refused.**

That assumption stopped holding with the 5.6 models. Claude Code 2.1.354 (December 21, 2026) kept the Claude apps gateway on the 5.5 models. The `auto_include_builtin_models` option left out Claude Opus 5.6 and Claude Sonnet 5.6, and requests for them were refused until an admin listed them under `models`. Add the two models there to let your users reach them.

A related change in the same release affects `enforceAvailableModels`. When the list allows the previous default model but not the new one, Claude Code was changed to keep the previous default. Before 2.1.354, it took the first entry in the list.